Zero usage, says a materials lab's adoption report for its new sample-database integration, even though researchers query it daily from the Claude Science desktop app. The report filters tool calls by name.

Claude Science calls connectors (MCP servers) from code it runs through its `repl` tool, so no block in its Compliance API local session transcript (Claude Enterprise; coverage of some products is in beta) is named after a connector. Each call sits in the `repl` `tool_use` block's `input`, for example `host.mcp("<server>", "<tool>", ...)`. Connector output appears in the matching `tool_result` only where the code printed it.

The report should parse the `input` string and match on its code, as in this Python:

```python
if block["type"] == "tool_use" and block["name"] == "repl" and not block["truncated"]:
    used = "host.mcp(" in str(json.loads(block["input"]))
```

Requests should pass `tool_use_input_max_bytes=-1`, so long code is returned up to the server maximum instead of being cut at 10,000 bytes before the call appears.